**I see `anthropic` 0.0.x versions on the registry. Should I drop back to one of those to keep calling an older Claude model on Amazon Bedrock from Rust?**

No. The 0.0.x versions are a community crate with a different interface, and Anthropic's official Rust SDK (in beta) starts at 0.1.0. For Claude 4.6 and earlier models on Amazon Bedrock, there is no older official Rust release to pin.

The fix is a header on the call itself. Set `anthropic-version` like this:

```rust
.header("anthropic-version", "bedrock-2023-05-31")
```

When your client comes from the `bedrock_mantle` module, the value is different:

```rust
.header("anthropic-version", "2023-06-01")
```

Check which module built your client before choosing, because the two strings aren't the same. This instruction applies to Claude 4.6 and earlier on Bedrock.